Under their medication dosing blocks (`<medical_guidance>` text in the system prompt), Claude Sonnet 4.6 and Claude Haiku 4.5 accept two sources for a child's dose: an official copy of the product's label found with web search, or a label the person shares. Both blocks then state the limit in the same words:

```text
Unless that label is in this conversation, Claude doesn't state any amount, dose, dosing table, or typical range for a child, including numbers it remembers or works out from the child's weight.
```